**Q: I gave our cleanup job `DeleteVault` so it could remove old credentials from a vault on Claude Platform on AWS. Did I pick the right action?**

No, swap it for `UpdateVault`. `DeleteVault` maps to deleting the whole vault, whereas `DELETE /v1/vaults/{id}/credentials/{id}` is authorized by `aws-external-anthropic:UpdateVault`.

Credential routes in Managed Agents vaults borrow the parent vault's IAM actions. On the read side, `GetVault` covers `GET /v1/vaults/{id}/credentials` and `GET /v1/vaults/{id}/credentials/{id}`. Every change goes through `UpdateVault`: creating (`POST /v1/vaults/{id}/credentials`), updating (`POST /v1/vaults/{id}/credentials/{id}`), archiving (`POST /v1/vaults/{id}/credentials/{id}/archive`) and deleting. A job that finds credentials and then removes them needs both `GetVault` and `UpdateVault`.